A board-game publisher's playtesting agent has a custom scoring tool that updates one shared counter. The developer wants faster runs and wonders whether allowing overlap could corrupt that counter.

It could. On `EnvironmentWorker`, the SDK helper for self-hosted sandboxes in Claude Managed Agents (beta, Claude API and Claude Platform on AWS), `max_concurrent_calls` (TypeScript: `maxConcurrentCalls`; Go: `MaxConcurrentCalls`) caps how many of a session's tool calls run simultaneously. The default of 1 runs them singly. Above 1, calls from different session threads run concurrently, so every tool, the scoring one included, has to be safe for concurrent calls. `None` in Python, `null` in TypeScript, or `-1` in Go removes the cap.

Within a single thread, calls remain sequential, except in a session with async tools. There, only calls to the same built-in tool go one at a time, and `write` and `edit` count as a single tool.